**Where does the group ID go when updating an RBAC group?**

Claude API, Update RBAC Group. Body or URL?

**Answer:** It goes in the URL. The endpoint identifies the group through a string path parameter called `rbac_group_id`:

```
POST /v1/organizations/rbac_groups/{rbac_group_id}
```

With a group whose ID is `rbac_group_012rppKaSVsmTo6NqRDXQXNF`, the full address is:

```
https://api.anthropic.com/v1/organizations/rbac_groups/rbac_group_012rppKaSVsmTo6NqRDXQXNF
```

The request body carries only the new `name`. Keep in mind that the RBAC Groups API is limited to Claude Enterprise organizations, and that a group provisioned by an identity provider (source type `"scim"`) can't be changed with this call, whatever ID you pass.